Some business rules feel so obvious to an owner that the owner would never think to state them. They appear when the owner corrects a step while doing the task, as in the illustrative remark "No, skip anything under USD 50". No interview would have produced that threshold, in the view of Anthropic's Small Business plugin. For this reason, `reference/capture.md` in the plugin's `build-agent` skill names corrections as the most valuable thing Claude can extract from a walked-through task.